**Annotated Listing: The `setup` Service for MCP Tunnels**

Below is the `setup` service from the programmatic-access Docker Compose file for MCP tunnels, a Claude Platform research preview. Its hardening keys are omitted here.

```yaml
  setup:
    image: us-docker.pkg.dev/anthropic-public-registry/images/mcp-proxy@sha256:d243d30642d39857a0579e465cb3b9bf3ae7c1141e83143bb6856777a31467a5
    entrypoint: ["/setup"]
    command:
      - init
      - --api-url=https://api.anthropic.com
      - --output=dir:/data
      - --token-version=1
    environment:
      - TUNNEL_ID
      - ANTHROPIC_FEDERATION_RULE_ID
      - ANTHROPIC_ORGANIZATION_ID
      - ANTHROPIC_WORKSPACE_ID
      - ANTHROPIC_IDENTITY_TOKEN
    volumes:
      - ./data:/data
    user: "65532:65532"
    profiles: ["setup"]
```

**`image` and `entrypoint`.** The digest is the same one used by the `mcp-proxy` service. Overriding the entrypoint with `/setup` turns that image into the setup component. The stack's third service, `cloudflared`, comes from its own digest-pinned `cloudflare/cloudflared` image.

**`command` and `profiles`.** The `init` subcommand targets `https://api.anthropic.com` and writes its output to the directory `/data`. The service sits in the `setup` profile and is invoked by name with `docker compose run --rm setup`.

**`environment`.** Five names are listed without values, and they are passed through from the shell. The federation rule ID has the form `fdrl_...`. `ANTHROPIC_WORKSPACE_ID` takes a `wrkspc_...` value and is needed when the federation rule is scoped to a workspace other than the organization's default. Without it, setup works in the default workspace. A tunnel that setup creates is placed in whichever workspace applies.

**`volumes` and `user`.** This mount has no `:ro` suffix, so it is writable, whereas `mcp-proxy` mounts the same directory as `./data:/data:ro`. UID `65532` is not root, so the host directory is handed over beforehand with `sudo chown 65532:65532 data`.

The contents of `data/` also make `init` idempotent. A repeat run picks up the tunnel ID and CA that are stored there and does not produce a second tunnel.